Six months after leaving a court-reporting software firm, a developer is rehired and accepts a fresh invitation to its Claude Platform organization. Her old laptop still holds an environment file with the personal API key she used for transcript cleanup, and requests made with it do not work. She assumes an admin needs to switch the key back on.

The old key is not coming back. A personal key belongs to an individual user, and Claude Platform archives personal keys when their user is removed from the organization. Archived keys are not restored, even when the same person is re-invited.

She has to create a new key and put it wherever the old one was stored. If her organization role is user or developer, she also needs to be added manually to each workspace, meaning each project, environment or team division, that she will work in.